**Switched my agent in Claude Managed Agents from `claude-opus-5-6` to `claude-opus-5-5`. It had effort set to `high`, and I thought effort always carried over on updates?**

It carries over only while the model `id` stays the same. When an update (`POST /v1/agents/{id}`) supplies a `model` object, the object's fields are replaced along with it, and `effort` is the sole exception. With an unchanged `id`, omitting `effort` leaves the stored level alone. With a changed `id`, an omitted `effort` resets to the new model's default.

```json
{"model": {"id": "claude-opus-5-5"}}
```

Because this body changed the `id`, your stored `high` was replaced by the default effort level of `claude-opus-5-5`. To choose the level yourself when switching models, set `effort` inside the `model` object.